Every morning a training coordinator reopens her AI chat, uploads the same five documents again and re-explains the project before any real work starts. Tim B., Principal AI Technical Specialist at HubSpot, named this as the bigger hidden cost of working before Claude Cowork. In Anthropic's Q&A with HubSpot leaders, Tim B. said that previously "I'd be manually uploading docs and re-establishing context every session." Claude Cowork gives Claude access to local files and lets it complete tasks autonomously, and Tim B. used that access directly: "Now everything lives in one local folder for the entire build." While building an internal AI enablement hub for HubSpot's blog team, Tim B. kept all reference context in a local folder Cowork could reach, which removed the upload loops.